# Code review: a Claude Code mod before its first release

These comments cover a Claude Code mod, which is plugin code that Claude Code loads as a hooks module.

**1. `hooks/hooks.json` has a typo.**

```json
{ "module": ["./register.js"] }
```

`claude plugin validate` passes on this mod but lists no `hooks` line. That symptom points to a `modules` key that is missing or misspelled. Change it to:

```json
{ "modules": ["./register.js"] }
```

**2. The `tool.check` hook rewords a decision.** The test transcript has a message containing `(allowModsToOverrideDenyRules)`. Claude Code's built-in guard writes it when a hook tries to loosen or reword the decision the message names, and that decision stands regardless. Return a stricter decision, or pass along the result:

```js
return await next(e);
```

The message appears in the transcript and the debug log. For a `claude -p` run, check the debug log.

**3. One `$.env.set` call throws.** Its error contains `is not for plugins outside policy to change`, so the guard refuses changes to that environment variable. Delete the call.

**4. `$.tool.register` throws.** The error contains `would be named as a tool of one of the organization's servers`. One cause is a plugin name equal to one of the organization's MCP server or plugin names. Rename the plugin, then update every hook that matches the tool's old full name. Should the error persist, ask an administrator whether `managed-mcp.json` is readable and valid.

**5. Watch the nesting in the generated file.** Scopes such as functions, blocks and loops can't nest more than 2,000 deep in a hooks module file. Past that limit the load fails with `code nested too deep to scan: more than 2000 scopes`, and `claude plugin validate` reports the same reason. If you hit it, rewrite the code so its scopes nest less deeply.